**Q: We upgraded our MCP SDK and now OAuth sign-in gets rejected with one identity provider. Our callback handler grabs `code` from the redirect like it always has. What did we miss?**

Check whether that provider's metadata advertises `authorization_response_iss_parameter_supported: true`. SEP-2468, the Model Context Protocol (MCP) proposal created 2026-03-25 on issuer validation, names this exact case as a behavioral change. When the authorization server advertises support but the host's callback handling doesn't forward `iss` (the issuer parameter) to the SDK, the flow is rejected. Rejections continue until the host reads `iss` from the redirect URI alongside `code` and passes both along. SEP-2468 is Final and preserved as the accepted design, so consult the current MCP specification for any later changes to these requirements.